Update External Storage, the Claude API's beta endpoint at `POST /v1/organizations/external_storage/{external_storage_id}`, accepts External Storage in any status. External Storage is a bucket in the organization's own cloud account, and its object carries a `status` field. Whatever that field holds, the endpoint can rename the storage or clear its name. That includes storage whose status is `{"type": "pending_configuration"}`.